Six kinds of comparison are available to conditions in rules for Anthropic's hookify plugin. A prefix is tested with `starts_with` and a suffix with `ends_with`. The presence of a substring is tested with `contains`, while `not_contains` passes only when the substring is absent. An exact match calls for `equals`, and a regular expression calls for `regex_match`. The chosen comparison is written as the `operator` of the hookify condition.

```yaml
  - field: file_path
    operator: regex_match
    pattern: \.tsx?$
```